The `tools` array in a Claude API request is where Anthropic-provided tools are declared, side by side with any user-defined tools. Anthropic's tools fall into two kinds. A server tool runs on Anthropic's infrastructure. A client tool has a schema that Anthropic defines, but your application handles its execution. Because both kinds sit in the same array, the place of declaration doesn't distinguish them; the place of execution does.